**How should imports look inside `src/anthropic`? And can I import inside a function?**

Anthropic's Python SDK repository (anthropics/anthropic-sdk-python) sets both rules in its CLAUDE.md contributor guide. Code inside `src/anthropic` always uses relative imports and never `from anthropic... import`:

```python
from ..._models import BaseModel
```

Imports belong at the top of the module. A lazy import, meaning one placed lower down so that it runs later, is allowed only with a comment saying why. The guide's example of a reason is that the lazy import keeps an optional or host-only dependency out of `import anthropic`.